# Timeline of a Zoom App Marketplace submission

The Zoom plugin's Marketplace Publishing & ISV Guide, in Anthropic's knowledge-work-plugins repository, divides publishing into six stages.

**Stage 1: Development.** The app is built and tested thoroughly. Before submission, the guide's checklist applies. On the listing side, every required OAuth scope (a permission the app requests) has a description, the privacy policy URL is valid and accessible, the terms of service URL is valid, a support email or URL is set up, the description of the app is clear and accurate, and the screenshots show what the app really does. On the functional side, the webhook for deauthorization (a customer uninstalling the app) cleans up, the OAuth flow runs to completion, and errors are handled in a user-friendly way.

**Stage 2: Submit for review.** Submission happens in the Marketplace portal at https://marketplace.zoom.us/.

**Stage 3: Review period.** According to the guide, this typically lasts 2-4 weeks.

**Stage 4: Address feedback.** The developer fixes any issues that review found. The guide's six common rejection reasons are:

- excessive scopes
- missing deauthorization handling
- a broken OAuth flow
- poor error messages
- privacy policy issues
- non-functional features

**Stage 5: Approval.** The app goes live.

**Stage 6: Maintenance.** Work continues after launch, with monitoring, updates and support.